**Claude Code settings that a user can't override**

An enterprise may need Claude Code settings that hold regardless of what individuals configure. Apart from narrow exceptions, such settings stay in force against a user's personal settings files and against `--settings` values. They are kept at the system level, and the exact path depends on the OS. The file that holds these enforced settings is `managed-settings.json`.